**Planning to retire manual Bundle edits entirely and go API-only. Realistic?**

Not for every Bundle. A Claude Tag Bundle gives Claude access to GitHub repositories wherever you attach it in Slack, and the Claude Tag API lets you manage those repositories from your own systems. Some Bundles, however, change only in claude.ai. The API can't change them, so any edit to one of those has to be made in claude.ai. Leave room in your process for a person to handle them there. Even for Bundles that the API does manage, people can still edit the repository lists in claude.ai, and the later change wins. Keep in mind that the Claude Tag API is a beta feature, available only to Claude Enterprise organizations.